For weeks, Tomasz, a procurement officer, kept supplier comparisons in his Claude chats in Excel. One morning the list is empty, though he changed no settings. His company runs Claude for M365 on a third-party platform without Claude accounts, and his Office had not been passing his work sign-in to the add-in until now.

While Office supplied no Microsoft Entra ID sign-in, Claude for M365 saved his conversations under its fallback, a random per-installation identifier. Conversations stored that way belong to the installation on that device and not to his directory account. As soon as Office supplies the Entra ID sign-in, the add-in stops listing them. It does not move them over to that sign-in either. They have not been deleted and remain on disk, but the list he now sees is the one for his Entra ID identity.